**I was thinking of adding the DynamicWhere.ex plugin to Claude, but I assumed Claude has to read through the library's entire documentation for every little request. Is that how it works?**

No. The DynamicWhere.ex plugin in the Claude marketplace does hold the complete API reference for the DynamicWhere.ex .NET library, but that reference is split by topic so that Claude reads only what a task needs. The topics that its listing names are queries, field-level policies, errors and the reflection cache. A task concerned only with errors, for instance, calls for the errors topic rather than the whole reference. The reference is there to help Claude write correct C# and JSON for the library.